**Is there a tidy Python one-liner for pulling the answer text out of a Claude Messages API response?**

Filter the response's content blocks by type and take the first match. `response.content` holds blocks that each have a `type`, and those of type `"text"` carry the answer in `.text`.

```python
import anthropic

client = anthropic.Anthropic()

response = client.messages.create(
    model="claude-opus-5-6",
    max_tokens=16000,
    messages=[{
        "role": "user",
        "content": [{"type": "text", "text": "What is a termination clause?"}]
    }],
)

text = next((b.text for b in response.content if b.type == "text"), "")
```

The second argument to `next` is the fallback: when the response has no text block, `text` becomes an empty string. Only the first text block is returned, so loop over `response.content` with the same type check if you want all of them.